Keeping translations consistent across many AI agents depends on two habits. First, each review finding must name the rule it rests on, so a broken rule lands in the work queue rather than diverging unnoticed. Second, the solution to an edge case is written up as a rule for all later agents. Both are part of the migration process in Anthropic's July 2026 article "How Anthropic runs large-scale code migrations with Claude Code."